**`system` and `tools` by message thread request type**

`system` and `tools` follow a strict rule in message threads, the beta feature that lets the Claude Messages API keep a conversation briefly. A create request (`"thread": {"type": "create"}`) carries them. So does a replay, which is a fresh create request that resends the full conversation after a thread is lost. A continue request, which sends only new messages, must omit both keys. Including either one there produces a 400, and setting the value to `null` produces the same 400:

```json
"system": null
```